Creating the automatic-sync webhook by hand for a Claude Team or Enterprise plugin marketplace on GitLab (beta) happens in the project's Settings > Webhooks, using a URL and token from Claude. On gitlab.com and self-managed versions 19.1 or later, Claude may give a Signing token: choose "Generate signing token" in GitLab and overwrite the result with it. A Secret token goes in the Secret token field instead. Turn on Push events, save, and optionally confirm HTTP 200 with Test > Push events. Both values come from the "Finish webhook setup in GitLab" message, which appears when the access token can't manage webhooks and reveals the token just once.